A market research firm runs a lead agent that hands survey analysis to several helper agents. The team wants the lead to stay responsive during long data pulls, and they are writing a readiness checklist before changing any code.

The feature that fits is async tools in Claude Managed Agents (beta, header `managed-agents-2026-04-01`), which lets an agent keep working and respond to messages while its tool calls run. It has four prerequisites:

* A configured agent whose model supports async tools
* A supported model on each predefined agent that the agent lists for subagents or workflows
* An agent environment
* The latest version of the SDK or the CLI

The second item matters most for this firm. Checking the lead agent's model isn't enough, because every predefined agent that it lists as a helper also needs a supported model.